**Q: Automation Anywhere Code has four skills, right? Build, explain, improve and onboarding?**

A: That's right. The Automation Anywhere Code plugin in the Claude marketplace includes exactly those four skills. The `build` skill creates Automation Anywhere solutions in Control Room through its API, from a plain-language description or a design document. The `explain` skill writes up an existing Process as a full Process Design Document in markdown. With `improve`, you review, record and share what the plugin has learned from your real work. Finally, `onboarding` is the guided, one-time-per-machine setup that connects `build` to a real Control Room tenant.